**Q: Compliance API Artifact version download: why is the checksum header there on some responses and missing on others?**

That is expected. `GET /v1/compliance/apps/code/artifacts/{artifact_id}/versions/{version_id}` sends a `Content-MD5` header only when the response is a single file stored uncompressed. A single file stored compressed doesn't get one, and a ZIP archive (the form you ask for with `multi_file_format=zip`) never does.

When `Content-MD5` is present, check the body you received against it. The value is base64, so compare your computed MD5 digest in the same encoding. Write your client so that a missing header is not itself an error, since many valid responses won't have it.